When the `supplier-quote-request` skill in Claude for Manufacturing encounters restricted technical data, such as ITAR, EAR or export-controlled material, it gives Claude three steps. Claude is to report the finding as blocking, name what was found and where, and state the specific question that needs answering. Usually that question is whether the candidate supplier holds the required registration and whether an export authorization covers the disclosure.